Subscribing to an MCP server's event and reading events are separate steps in Claude Code. To see which events the connected servers offer and subscribe to one, Claude calls `McpEvents`. To read MCP events, or the notifications waiting in the queue of a cloud or Remote Control session, Claude calls `ReadNotifications`.